**Q: Which version and beta headers go with the Claude Tag Slack channel update call?**

The Claude API's beta Update Slack Channel endpoint (`POST /v1/organizations/claude_tag/slack_channels/{id}`) accepts two such headers, and both are marked optional. `anthropic-version` is a string, and `anthropic-beta` is an array of `AnthropicBeta` values. Anthropic's example request for this endpoint sends them with these values:

```
anthropic-version: 2026-10-21
anthropic-beta: experimental-claude-tag-2026-10-21
```

If you are adapting code from another Claude API call, compare its header values with these two, since the beta name here is specific to Claude Tag. The same example request also sets `Content-Type: application/json` and passes the API key as `Authorization: Bearer $ANTHROPIC_API_KEY`.